**Q: I'm an early-stage founder building on Claude. Has anyone further along shared advice on working with Anthropic?**

A: Anton Osika, co-founder and CEO of Lovable, a platform for building software through conversation, has. Anthropic's Problem Solvers page quotes him: "My advice to founders working with Anthropic would be to dig into a partnership, ask for help, and spend time with the team. These are humans who really care." The advice sits alongside his working thesis that trust is the most underrated advantage in AI, and that gaining it requires craft, care and obsession. Anthropic says that the partnership, with dedicated people embedded in Lovable's work, has been central to that bet.